**Auto-approval or confirmation for tool calls**

Calls that a Claude Managed Agents agent makes to its `bash` or `edit` tool can be approved automatically or made to require confirmation, and Terraform sets this separately for each tool. Three options exist: `auto`, `always_ask` and `always_allow`. They are written inside the optional `permission_policy` attribute of the tool's block under `tools.agent_toolset_20260401.configs`, on Anthropic's `anthropic_beta_agent` resource.

```terraform
configs = [{
  edit = {
    enabled           = true
    permission_policy = { auto = {} }
  }
}]
```